An auction house keeps its lot descriptions in a desktop cataloging program that has no export. A developer there wants Claude to read the screen, click through records and type corrections. Her first plan was to add this job to an agent that runs on Claude Managed Agents.

That plan won't work, because Claude Managed Agents does not offer the computer use tool, the feature that gives Claude screenshots plus mouse and keyboard control. She has to reach it through the Messages API instead, by sending requests to `/v1/messages` with the `computer` toolset or tool. The toolset takes one entry in `tools`:

```json
{"type": "computer_toolset_20260801"}
```

Claude answers with `tool_use` blocks that carry `"toolset_name": "computer"`. Her own application executes each call in an environment she controls, such as the machine where the cataloging program runs.